CLAUDE.md, the file of conventions, commands and architecture notes that Claude reads at the start of each Claude Code session, belongs in git at the repo root, according to Anthropic's AI-native SDLC playbook. Checking it in means the whole team shares one version and changes are reviewed like code. The playbook counts this as a governance benefit: because the file is version controlled, the instructions the agent works to are reviewable and auditable, edits are logged in git history, and code owners approve them in PR review.